An MCP connector integration that already sends `mcp-client-2025-11-20` swaps that header out when moving to the newer beta, since the newer header includes the older one and takes its place. The move is possible on the Claude API and on Claude Models on Google Cloud (Anthropic managed), which are the platforms where the newer header is offered. Its name is `mcp-client-2026-09-15`.